**What happens to a brand guide after upload**

A brand guideline or screenshot that a user supplies while making a Claude design or doc is kept in persistent storage. Its retention and deletion are governed by the policies that apply to Anthropic's other products for organizations, on Team and Enterprise plans alike. Organizations with data residency requirements should know that Claude Design doesn't currently support them.